**Q: I'm new to this and my Claude API agent is slow. Should I just try settings until it feels quick?**

Build an eval and set a quality bar first. The Claude Cookbook on latency optimization puts this step at the start because some of the fastest settings fail on accuracy. Base the eval on your own tasks, and decide up front the lowest quality you'll accept; that threshold is the bar. Rerun the eval on every change. Then test combinations of latency levers that could help, such as prompt caching, lower effort or fewer round trips, and ship the fastest combination that clears the bar. Keep rerunning it afterward, since traffic, tasks and models change.